Roots, a Model Context Protocol (MCP) feature, provides "informational guidance" about which directories or files a server should operate on. Servers are not required to respect roots, which reduces their usefulness. SEP-2577, created on 2026-04-14, deprecated Roots for three reasons: these vague semantics, low adoption (few clients implemented it and few servers relied on it), and the existence of more explicit alternatives that overlap with it.